Notability evaluates each new Claude model for Notability Learn, its AI study layer, with a large amount of qualitative review of output. Senior Engineer Matt Todd explained that this is because "there are so many different failure mechanisms." He named user reports from the thumbs up/down buttons as the most important metric. Notability rolls new models out slowly while watching perceived performance and building confidence, and it runs an internal evaluator on every release.